The Skills API is where custom skills for Claude Managed Agents are uploaded to a workspace, a skill being filesystem-based expertise that an agent uses on demand. The upload is a zip or a set of files sent to this endpoint:

```
POST /v1/skills
```

The call returns a `skill_*` id. The Skills API is out of beta, so `/v1/skills` itself needs no beta header. Attaching skills to an agent, however, is still a Managed Agents beta call.